The board-minutes skill in Anthropic's corporate-legal plugin does not determine whether a resolution is legally valid or sufficient. Its job is to draft in house format, meaning the structure and resolution language learned from the company's seed minutes, the sample minutes that serve as its template. In the skill's words, "legal judgment on adequacy is the attorney's call."